**The smallest test that proves access works**

Before wiring Claude into a ticket-sorting tool, a support engineer wants a quick check that her AWS access works. She has signed in with `aws sso login` and run `pip install -U "anthropic[bedrock]"`.

A short file using Anthropic's Python SDK calls Claude in Amazon Bedrock through the bedrock-mantle endpoint, one of Bedrock's two web addresses for Claude. She saves this as `first_reply.py`:

```python
from anthropic import AnthropicBedrockMantle

client = AnthropicBedrockMantle(aws_region="us-east-1")

message = client.messages.create(
    model="anthropic.claude-sonnet-5",
    max_tokens=1024,
    messages=[{"role": "user", "content": "Hello, Claude"}],
)

for block in message.content:
    if block.type == "text":
        print(block.text)
```

The client is the object that requests go through, set here to `us-east-1`, the Region she gave her profile. The `model` line names Claude Sonnet 5 by its model ID. The loop prints the text blocks of the reply. She runs `python first_reply.py`, and Claude's answer appears in the terminal.